# Troubleshooting: Claude Code requests fail or stall behind a gateway or proxy

An LLM gateway or proxy sits between Claude Code and the model provider, and some of them mishandle parts of the traffic. Each symptom below has a matching environment variable, which you set to `1`.

**The gateway's upstream rejects structured-output fields.** Use `CLAUDE_CODE_DISABLE_STRUCTURED_OUTPUTS` (Claude Code v2.1.288 or later). Claude Code stops sending the `output_config.format` field and the `anthropic-beta` value that goes with it. The other pre-release capabilities that `CLAUDE_CODE_DISABLE_EXPERIMENTAL_BETAS` turns off stay on.

**The gateway rejects the `thinking` parameter.** Use `CLAUDE_CODE_DISABLE_THINKING`. The parameter is left out of requests for main conversation turns, subagent turns, and the compaction summary. This is a compatibility option only: a model that thinks by default may keep thinking. On the Anthropic API, `MAX_THINKING_TOKENS=0` is the way to disable extended thinking explicitly.

**Compressed responses never finish.** If the proxy leaves compressed model responses unfinished, `CLAUDE_CODE_DISABLE_RESPONSE_COMPRESSION` (v2.1.331 or later) asks for uncompressed ones. Project and local settings can't carry this variable, because Claude Code ignores it there. It isn't recommended for self-hosted runners or Remote Control.

**A failed request shows up three times in the gateway log.** On any connection other than a direct one to the Claude API, Claude Code can make two more attempts after a `400` or `422` that it doesn't recognize. The first repeats the request unchanged, and the second leaves out the thinking blocks from earlier turns. `CLAUDE_CODE_DISABLE_REPLAYED_THINKING_PROBE` (v2.1.334 or later) switches off both attempts.

To apply one fix for a single terminal session on macOS, Linux, or WSL:

```bash
export CLAUDE_CODE_DISABLE_STRUCTURED_OUTPUTS=1
claude
```